It is late, and Tobias wants his half-finished branch of the Claude Agent SDK for Python on the remote so that a colleague can look at it in the morning. Every push stops on lint errors in code he hasn't tidied yet. He is thinking about deleting the check from his clone altogether.

He doesn't need to remove anything. The check is the pre-push hook that `./scripts/initial-setup.sh` installs for contributors to anthropics/claude-agent-sdk-python, and it runs lint checks before pushing. A contributor can skip it temporarily by adding one flag to the push:

```bash
git push --no-verify
```

The bypass is a temporary measure. The hook's lint checks match the project's CI workflow, so Tobias still has the same lint errors to fix in his branch once his colleague has looked at it.